Internals of the `anthropic` package that are public in a technical sense, but were never intended or documented for outside use, are one exception to SemVer (Semantic Versioning) in the Anthropic Python SDK. Backward-incompatible changes to them may be released in a minor version. Application code that depends on these internals can therefore break even when the major version number stays the same.